`sub`, the subject claim in an Idira Secure Workload Access JWT-SVID (a short-lived JWT holding a workload's SPIFFE ID), is expected to be the SPIFFE ID that your Workload Identity Federation rule matches. When an exchange for a Claude API access token fails with `match_subject_prefix`, read `sub` first. Provided it is the SPIFFE ID of your workload or of the workload's spiffe-helper, edit the rule's `subject_prefix` so that it matches.